Cutting off Claude's access to Microsoft 365 data doesn't force a user with a work or school account to go back to an admin afterward. Provided the consent that the admin granted remains active, the user can reconnect later without a new approval. Access is removed by locating Microsoft 365 among the connected services in Claude and clicking "Disconnect," which ends the user's connection through the Microsoft 365 connector.